A tumor biologist has automatic cell type labels for his samples and needs to tell which ones the model was sure about.

The function `map_query_to_reference`, from the scArches guide in the scvi-tools skill of Anthropic's bio-research plugin, adds three `obs` columns for this. It does so only for scANVI models, which are trained with labels; a run with `model_type="scvi"` adds none of them.

```python
if model_type == "scanvi":
    adata_query.obs["predicted_cell_type"] = query_model.predict()
    soft = query_model.predict(soft=True)
    adata_query.obs["prediction_confidence"] = soft.max(axis=1)
    adata_query.obs["confident"] = adata_query.obs["prediction_confidence"] >= confidence_threshold
```

`predicted_cell_type` holds the label. `prediction_confidence` is each cell's highest probability from `predict(soft=True)`. `confident` is a boolean that is true when that value is at or above `confidence_threshold`, 0.5 by default. If many cells score low, the guide names novel cell types as the cause and advises annotating those cells manually.